`--scope "org:admin"` is the replacement for `--admin` when an admin sign-in with Claude's `ant` CLI fails with `This organization doesn't allow signing in without an API key`. Rerun the admin sign-in commands with that substitution. The token you get can manage the organization, but it can't call Claude.

```bash
unset ANTHROPIC_API_KEY

ant auth login --profile admin --scope "org:admin"
export ANTHROPIC_AUTH_TOKEN=$(ant auth print-credentials \
  --profile admin --access-token)
```